**Questions and Answers About Harvey and Claude**

*What is Harvey?*
Harvey is a legal AI company serving law firms and Fortune 500 enterprises. Its domain-specific platform incorporates Claude's reasoning for contract analysis, due diligence and litigation. In Anthropic's case study it appears as a small, North America-based legal-industry company on the Claude Platform.

*Where can Harvey customers use Claude?*
Claude models can be selected on key product surfaces that include Assistant, Vault and Workflows. They help customers review and draft documents faster, matching the voice and tone of their own organization or their end customers.

*Why does long-context reasoning matter to Harvey?*
Legal work involves extensive documents. Niko Grupen, Harvey's Head of Applied AI, put it this way: "The ability to effectively reason over a maximally-utilized context window remains a significant challenge, and Claude performs really well at upper token thresholds." A context window is the amount of text, measured in tokens, that a model can work with at once. The case study does not say which Claude model version he meant.

*What is BigLaw Bench?*
It is Harvey's proprietary benchmark, applied to every model the company tests, and it measures the ability to finish real-world legal tasks. Grading covers substance, including accuracy, materiality and hallucination rates, and form, such as tone, length and formatting.

*Who brings the legal expertise?*
Former Big Law attorneys work at Harvey as legal researchers, seated alongside AI researchers and engineers. Grupen calls this embedding of domain experts Harvey's "secret sauce": the groups whiteboard together from the concept stage and map legal problems to model problems.